**Q: I'm brand new to the Zoom Video SDK for Windows and I've got my SDK object, but I can't see where things like chat, recording or screen sharing live. How do I get at them?**

Those features sit on helper objects that the `IZoomVideoSDK` entry point hands out through getter methods. The Windows API reference in the Zoom plugin of Anthropic's knowledge-work-plugins repository lists seven:

- `getVideoHelper()` covers camera and video control.
- `getAudioHelper()` covers mic and speaker control.
- `getShareHelper()` covers screen sharing.
- `getChatHelper()` covers chat messaging.
- `getUserHelper()` covers user management.
- `getRecordingHelper()` covers cloud recording.
- `getCmdChannel()` returns an `IZoomVideoSDKCmdChannel*` for custom signaling.

The first six return pointers named after their helper, so `getChatHelper()` gives an `IZoomVideoSDKChatHelper*` and `getRecordingHelper()` gives an `IZoomVideoSDKRecordingHelper*`.